"Which failures get a second try, and which reach my code at once?" asks the engineer writing the operations runbook for a parking-garage kiosk that calls Claude from .NET. For the Anthropic C# SDK, the automatically retried errors are:

- Connection errors and timeouts
- 408 Request Timeout
- 409 Conflict
- 429 Too Many Requests
- 5xx server errors

The runbook needs one exception beneath that list. A response may carry an `x-should-retry` header with the value `true` or `false`. When the header is present, the SDK obeys it instead of the status code. A 5xx response marked `false` is therefore not retried, and a response marked `true` is retried even though its status is missing from the list. By default the SDK makes up to two retries, a number that `MaxRetries` changes.